Long file writes are shown as they're made when Claude Code runs on Bedrock in AWS GovCloud, a change that came in version 2.1.346. It has one condition: `ANTHROPIC_BEDROCK_BASE_URL` must name the host of Bedrock on AWS GovCloud. Users who would prefer not to see the writes as they happen can set `CLAUDE_CODE_ENABLE_FINE_GRAINED_TOOL_STREAMING=0`.